**Letting Claude compute an answer by running Python**

*Q: How do I get Claude to actually run a calculation in code through the Claude API? I'm on the Python SDK.*

A: Declare the code execution server tool, which lets Claude write Python and run it in a sandbox that Anthropic hosts. Pass type `code_execution_20260120` and name `code_execution`:

```python
import anthropic

client = anthropic.Anthropic()

response = client.messages.create(
    model="claude-opus-5",
    max_tokens=1024,
    tools=[{"type": "code_execution_20260120", "name": "code_execution"}],
    messages=[
        {"role": "user", "content": "Find the mean and standard deviation of [2, 4, 6, 8, 10]"}
    ],
)
```

For a `claude-opus-5` request like this one, the response carries three things: the Python that Claude wrote, the stdout that the sandbox produced when running it, and a closing text answer.